**Our App Engine app already federates to the Claude API. A new Compute Engine job needs access too. New issuer?**

Keep the issuer you have and add a federation rule. In Workload Identity Federation, the one issuer at `https://accounts.google.com` covers every Google Cloud surface: Cloud Run, Compute Engine (GCE), Cloud Functions, App Engine, and GKE with Workload Identity. Workloads are told apart by federation rules, which match claims in the identity token such as the service account's `sub` and `email`.

One GKE pattern differs. Pods that don't bind their Kubernetes service account to a Google service account can use the cluster's own OIDC issuer with a projected `serviceAccountToken` volume, and that path uses a cluster-specific issuer instead of `accounts.google.com`.